**Got a 429 from Claude in my C# app. Did the SDK already try again before surfacing it, or was that the first attempt?**

With default settings it normally tried again first. The Anthropic C# SDK retries certain errors up to two times, which makes three attempts in all, and 429 Too Many Requests is one of those errors. The full list of retried failures is:

- connection errors and timeouts
- 408 Request Timeout
- 409 Conflict
- 429 Too Many Requests
- 5xx server errors

One exception applies: when a Claude API response carries an `x-should-retry` header set to `true` or `false`, the SDK obeys that header rather than the status code. If two retries is the wrong number for your app, change it with the `MaxRetries` property.